Which Fable model did early testers rate above Claude Fable 5.1 for writing, and near Claude Opus 5.5 for clarity? A team running Claude Fable 5.1 that cares about prose quality may ask this before migrating, and so may a team used to how clearly Claude Opus 5.5 writes. Both judgments are ratings from early testers, and the model they describe is Claude Fable 5.2.